**Which organizations with restricted changes can still prune a Claude Tag Bundle over the API?**

Remove-only requests to the Claude Tag API (beta, Claude Enterprise only) are allowed for three kinds of restricted organization:

* One approved for a customer-managed encryption key (CMEK), or with a setup in which Anthropic cannot rule out such a key
* One that stores its data outside the US
* One not enabled to run Claude's sessions in the cloud

That assumes neither stricter restriction also applies, since a restricted compliance configuration or actual CMEK use takes precedence. Prune carefully: these organizations are restricted on additions, so a repository or plugin that you take out of the Bundle might not go back in.